**Measuring what a plugin contributes over no plugin**

A high score alone doesn't show how much of the result a Claude Code plugin is responsible for. Running the same cases without the plugin gives a baseline to compare against. `claude plugin eval` (Claude Code v2.1.269 or later) decides per case whether to run that baseline unless told otherwise. To add it, pass `--ablation with-without`; to skip it and run one arm only, pass `--ablation none`. Both are values of the `--ablation <mode>` option.